Whether a Claude API request actually received Priority Tier can vary, since requests beyond an organization's committed capacity fall back to standard tier. The Messages API response answers the question in the same object that reports token counts:

```json
{
  "usage": {
    "input_tokens": 410,
    "cache_creation_input_tokens": 0,
    "cache_read_input_tokens": 0,
    "output_tokens": 585,
    "service_tier": "priority"
  }
}
```

The field to read is `service_tier` inside `usage`, here set to `"priority"`. Service tiers are a legacy feature, and Priority Tier depends on an existing commitment.